**Did mostly-right answers get partial credit?**

*Q: Claude Cookbook RAG eval: two of three facts right. Pass or fail?*

Fail, if the missing fact was critical. The end-to-end evaluation recorded in the Retrieval Augmented Generation guide (July 2, 2024) used Claude 3.5 Sonnet to give each answer a `true` or `false` verdict against a reference, the Correct Answer. An availability answer that listed Canada and Europe but dropped the United States was marked incorrect. So was one that rightly placed a tool in the Developer Console but omitted its May 10th, 2024 release date. Contradicting the reference's core claim also failed: an answer naming Claude 3 Haiku where the reference named Claude 3 Sonnet was rejected, and the judge noted that its detailed reasoning did not make it correct.